Seeing two coordinate spaces at once makes it concrete how an image is resized for the model and how a point is scaled back. Anthropic's computer-use-best-practices quickstart (claude-quickstarts repository) offers a small web page for this: upload an image, describe a target such as "the blue Submit button", and view the original and the resized copy side by side with a marker on both. This click-style starter is the localization demo, roughly 100 lines in `dev_ui/localization_demo/server.py`, served at http://127.0.0.1:8001 by:

```bash
python -m uvicorn dev_ui.localization_demo.server:app --reload --port 8001
```